A manufacturing firm runs its Claude Enterprise MCP tunnel on three Docker Compose machines that serve factory maintenance tools. An operator has written a loop that runs every repair command on all three, and a fix now calls for rerunning setup.

Setup must stay out of that loop. On Docker Compose it belongs on the first host only. Run on an added host, meaning a machine joined to the install later, it can do two unwanted things: add a second certificate authority (CA) to the tunnel, and replace that host's certificate.

The operator should log in to the first host and run setup from its deployment directory. An added host uses its first host's CA. Research preview tunnels follow these instructions only on release 3.0.0 or later.